# One check, three clouds: how CMEK verification ties a key to an organization

Anthropic offers three ways to test a customer-managed encryption key (CMEK): **Verify** in the Claude Console, **Add** on claude.ai, and the validate call in the Admin API. All three run an identical check. The Claude Console reports a failure as **Connection failed**, and the likely reasons depend on whether the key is held in AWS KMS, Google Cloud KMS, or Azure Key Vault.

Each provider has a place where the key is associated with the organization, and a mistake there fails the check:

- **AWS KMS** uses an `org_uuid` condition in the key policy. It must list the Anthropic organization ID as a bare UUID, with the `org_` prefix removed.
- **Google Cloud KMS** uses an organization label on the key, holding the Anthropic organization ID in lowercase.
- **Azure Key Vault** uses an organization tag, which must be on the key's current version.

The other causes are specific to each cloud. On AWS KMS, a `compartment_uuid` condition has to include the compartment ID of each workspace that the key is attached to. On Google Cloud KMS, the domain restricted sharing organization policy can block the grant to Anthropic's service account until an exception is added, and a disabled or destroyed key version fails because the primary version must be enabled.

Azure Key Vault has three more causes. An unsupported key type, or an AES key under 256 bits, is resolved by creating a key of a supported type and adding that key instead. A new role assignment can need a few minutes to take effect, so the fix is to wait and try again. The vault's network rules can also block Anthropic.